**Everything passed, yet no channel can use it**

Kwame manages tooling for an architecture firm. He connected the firm's project-data proxy, saw **Passed**, and created a new bundle in the same dialog. Claude still can't use it in any Slack channel.

With Claude Tag, Claude uses a gateway only in the channels where the gateway's access bundle applies. A bundle created inside the **Connect a gateway** dialog applies nowhere until an admin chooses places for it, so Kwame's new bundle holds a connection that reaches no channel yet.

His next step is to choose where the bundle applies, for example the project teams' channels. Even there, use of the gateway stays within Claude Tag's limits for channels with guests and for Slack Connect channels, which matters for any such channel on his list.